**Q: I heard Anthropic planned a second round of its small business tour in different cities, beginning in Boston. Do I have that right?**

Yes. In a September 10, 2026 article by Lina Ochman, its Head of U.S. SMB, Anthropic announced that part two of the Claude SMB Tour would kick off that fall with an all-new slate of cities, starting with Boston on September 16. The first round had run free, half-day workshops in ten places, including Chicago, Dallas and San Jose. Anthropic said the second round would collect even more feedback and learnings from small businesses and entrepreneurs to improve its product, and that more details were still to come.